# Troubleshooting: Claude Haiku 4.5 is missing under "More models"

**Symptom.** You open the model selector in chat, Claude Cowork, or Claude Design, click "More models", and Claude Haiku 4.5 is not in the list. You may also notice that your selected model now reads Claude Haiku 5.5, although you never picked it.

**Cause.** On the Free, Pro, and Max plans this is expected. Since October 29, 2026, Haiku 4.5 can no longer be chosen under "More models" on those plans. Anyone whose selected model was Haiku 4.5 at the time was switched by Claude to Haiku 5.5, which explains the new model name.

**Check your plan first.** The removal did not apply to Team and Enterprise plans. Haiku 4.5 is still available on them, so the October 29, 2026 change explains a missing entry only on a Free, Pro, or Max plan.

**What you can do on Free, Pro, or Max.** You can keep working with Haiku 5.5, or choose another model in your chat:

1. Find the model name beside the send button and click it.
2. Pick a model from the list, or click "More models" for further options.

**What will not help.** Moving to another app does not bring the model back on these plans, because the removal included Claude Desktop and Claude Mobile.